Midway through the afternoon, an accountant sees a banner in Claude saying that connectors couldn't load. She mentions it to Omar, who runs their Claude Enterprise organization, and he has a worry: during that glitch, could a tool he had blocked through a custom role have slipped through and changed something in Jira?

It could not. When connector permissions briefly can't load, Claude shows a banner reporting that connectors couldn't load and offers a retry. Access fails toward denying, never toward granting, so no blocked tool ever reaches the connected service during the gap.

The practical effect runs in the restrictive direction, and the accountant's next step is to use the retry on the banner. Omar has no need to re-block tools because of the interruption.